Getting Claude for Government usage and cost figures into an organization's own tools starts with a setting that an admin switches on. The place to do it is Settings > Config. What gets enabled there is the Analytics API, a beta feature that the Claude changelog announced for Claude for Government on Dec 17, 2026.